Midway through planning a spring fundraiser with Claude, a charity's communications officer needs to know which of two versions of last month's appeal did better. He would rather ask the question in ordinary words than break off the planning to hunt for the figures.

The charity's emails go out through Brevo, so the Brevo plugin in the Claude marketplace fits his need. According to its listing, connecting Brevo to Claude lets users analyze email campaign performance and A/B test results (comparisons between two versions of a campaign), look up contacts, and explore audience segments in plain language, "all without leaving your conversation." Once he has connected the account through the listing's "Add to Claude" link, he can ask about the test result, then about a particular donor's contact record or a segment of supporters, in the same conversation.